**`CLAUDE_CODE_DISABLE_ULTRATHINK` in Claude Code**

`CLAUDE_CODE_DISABLE_ULTRATHINK` is a Claude Code environment variable with a single job: set to `1`, it turns the `ultrathink` keyword off. It requires Claude Code v2.1.316 or later. A value exported in your shell lasts for that terminal session, so set it before launching `claude`, as shown here for macOS, Linux or WSL:

```bash
export CLAUDE_CODE_DISABLE_ULTRATHINK=1
claude
```